Release 0.17.x of self-hosted Claude Managed Agents, and every earlier release, should run with idle cleanup off after a rollback. Idle cleanup is the feature that removes a session's `/workspace` files after a set idle time, and on these releases it can delete files that you still need. The condition has no waiting period that runs out: if your deployment is on 0.17.x or earlier, keep cleanup disabled until you upgrade again.